**Q: I run quality at a plant and I'm looking at the claude-for-manufacturing register. If an item has no due date, I expect it just counts as on time since it can't be late. True?**

No, it counts as neither. On the claude-for-manufacturing plugin's Quality Register page, a row with a null `due_date` reads *no due date* and is never counted as overdue or as on time. The quality register record contract defines `due_date` as the next committed date for a nonconformance report (NCR): the escape clock, meaning the NCR's notification deadline, and then a customer-stated 8D due date. Both the `ncr-writeup` and `root-cause-capa` skills can write the field.